# Which credential wins when an API key and a customer token share a process

Linked billing belongs to Claude Platform OAuth, a beta service. It gives your app an OAuth access token for each linked customer, and that token can bill only that customer. The limit matters most where code you don't fully control calls Claude, such as an agent's sandbox. It holds only if the token is the credential that authenticates the request, and an `ANTHROPIC_API_KEY` set in the same process can displace it.

Clients fall into three groups when both credentials are present.

**Clients that substitute the key.** The `ant` CLI sends the API key in place of the customer's token. An Anthropic SDK client that picks the token up from the `ANTHROPIC_AUTH_TOKEN` environment variable does the same.

**Clients that ignore the key.** If you pass the access token to an SDK client at the moment you build it, the client sends that token and nothing else. A key in the environment has no effect on it.

**Clients that send both.** Other clients can attach the key and the token to one request. The key takes precedence in that case. The Models endpoints are the exception, because there a request carrying both credentials can be refused.

The consequence is the same whenever the key leaves the process: the Claude API uses the key to authenticate the call. The request is then no longer confined to the one customer, which was the reason for using a per-customer token in the first place. Of the ways to supply a token that are described here, passing it to the SDK client at construction is the one that keeps the restriction in place when a key is present.